**Manifest keys and their Plugins API field names**

`name`, `displayName`, `description`, and `version` are the values a plugin declares in its manifest. The Claude Enterprise Plugins API exposes them as `name`, `display_name`, `description`, and `manifest_version`. If a value is not declared, `display_name`, `description`, or `manifest_version` is `null`. A plugin synchronized from Git has a second place for these values: its entry in `marketplace.json`, the file listing the marketplace's plugins. That entry sets `name` and can set the other three, so the API fields may not match the plugin's own `plugin.json`.